Helm setup and Docker Compose setup both come after forward proxy preparation on a new install of a Claude Enterprise MCP tunnel. One part of that preparation depends on files that may not exist yet. The `HTTPS_PROXY` address is written into `values.yaml` on Helm or `docker-compose.yaml` on Docker Compose, so skip the address step if you haven't written this install's own files.